The services of the openshell-policy quickstart (anthropics/claude-quickstarts) should not be able to alter the list of signers they trust. File ownership does most of this work: `policy/`, `agentpolicy.yaml` and their parent directories belong to the policy owner, while a separate service account has write access to `state/` alone. A person with write access to `policy/` runs `agentpolicy check`, `agentpolicy ceiling`, and `promote` or `shrink` with `--apply`. To make the services stop rather than run when their account could change or swap out `signers.yaml`, set `protect_signers: true`.